**Our migration job runs for ages while Claude waits, and the next request misses the cache. Fixable?**

Yes. With async tools on the Claude Messages API, Claude calls the wait tool and your application leaves that call unanswered until a result is ready. No request is open in the meantime, and a wait that outlasts the prompt cache's lifetime loses the cache.

To keep it, send the previous request again with `max_tokens: 0` before the cache expires. The previous request is the one that Claude answered with the wait call. If Claude called `wait` in its response to request 2, request 2 is the one you resend. Some requests can't use `max_tokens: 0`, so check yours against the prompt caching documentation first.